**Q: I'm building a "top 10 connectors by number of users" widget. Do I need to set the sort direction, or does the API pick one?**

The default already fits. On the Claude API's Get Connector Usage endpoint, `GET /v1/organizations/analytics/connectors` (Claude Enterprise plan, `read:analytics` scope), `order` defaults to `desc` when `order_by` names a metric, which gives a top-N ranking.

```
GET /v1/organizations/analytics/connectors?date=2026-06-01&order_by=distinct_user_count&limit=10
```

`order` is either `asc` or `desc`. It applies to `order_by`, or to the default sort field, `connector_name`, when `order_by` is omitted. For that sort column the default direction is `asc`. Add `order=asc` to the request above to see the connectors with the fewest users first. Sending `order` without `order_by` returns 400 if the request has `group_by[]` or a filter on `product`, `rbac_group_id` or `user_id`.